Anthropic's agent templates for financial services cover four kinds of work: pitch books, credit memos, KYC (know your customer) screening, and fund accounting. They are delivered in two forms. In Claude and in Claude Code, Anthropic's terminal coding agent, the templates are available as plugins. For Claude Managed Agents, they are available as a cookbook.